After the holidays, a used-bookstore developer moves his recommendation agent's seasonal note into an archive folder. His feed of newly added notes stays silent, although a file now exists at a location that was empty before.

The move was a rename in a Claude Managed Agents memory store (public beta), done with the Python SDK:

```python
client.beta.memory_stores.memories.update(
    mem.id,
    memory_store_id=store.id,
    path="/archive/holiday_picks.md",  # rename
)
```

Each mutation records a memory version, an immutable snapshot with an `operation` field. Changing only `path` through `memories.update` records `"modified"`. A `content` change gets the same value, and so does an agent's write to the store mounted in its session container. The value `"created"` comes from `memories.create` at a new path. To see renames, his feed must look among `"modified"` versions. Renaming onto an occupied path returns `409` `memory_path_conflict_error`.